When code has to fetch, change or remove one resource of a beta Managed Agents session, the Anthropic TypeScript SDK expects that resource's ID in the first position rather than the session's ID, even though the path `/v1/sessions/{session_id}/resources/{resource_id}` names both. A GET there returns `ResourceRetrieveResponse`, a POST returns `ResourceUpdateResponse`, and a DELETE returns `BetaManagedAgentsDeleteSessionResource`. The matching methods under `client.beta.sessions.resources` are `retrieve`, `update` and `delete`.

```
client.beta.sessions.resources.retrieve(resourceID, { ...params })  // GET
client.beta.sessions.resources.update(resourceID, { ...params })    // POST
client.beta.sessions.resources.delete(resourceID, { ...params })    // DELETE
```